**We decommissioned SPIRE last quarter, but our pods on a self-managed Kubernetes cluster still need to call the Claude API. Do we have to bring SPIRE back to use federation?**

You can leave SPIRE retired. Workload Identity Federation (WIF) supports self-managed Kubernetes clusters directly, using the cluster's native projected service account tokens as the credential for the Claude API. SPIRE matters only on the SPIFFE route, where it issues each workload a JWT-SVID, a signed JSON Web Token whose `sub` claim is the workload's SPIFFE ID. A cluster without SPIRE to issue those tokens takes the Kubernetes route instead. Anthropic's guide "Use WIF with Kubernetes" covers that setup, so follow it rather than the SPIFFE guide.